A looping scheduled task in Cowork could consume many more provider tokens once Claude Desktop v6.28899.2, released 2026-11-19, raised the cap from 100 turns to 10,000 in third-party (3P) deployments. The higher cap was meant to let long tasks complete. Administrators can stop a runaway task with a token limit, keeping in mind that cached tokens are not counted against it. That limit comes from `inferenceMaxTokensPerWindow` used together with `inferenceTokenWindowHours`.